**Q: What format do the IDs take when filtering project analytics? I have a plain UUID for one of our groups, and some people left it recently.**

The plain UUID is fine. For `filter[]` on Get Chat Project Usage (`GET /v1/organizations/analytics/apps/chat/projects`, Claude Enterprise, `read:analytics` key), `rbac_group_id` accepts either a bare group UUID or the tagged form, `rbac_group_...`, which appears in responses and in the spend-limits API. The other two dimensions use tagged IDs: `claude_proj_...` for `project_id` and `user_...` for `user_id`.

Group filtering uses time-of-usage attribution. A user matches if they held the group at any moment of a covered UTC day, so people who have since left still match for the days on which they were members.